**Q: I mix up the Files API and the Skills API. Are they two names for uploading stuff to Claude?**

No, they are separate parts of the Claude API that manage different things.

The Files API is for files. You upload and manage them there so that they can be used across multiple API calls. Its endpoints are `POST /v1/files` and `GET /v1/files`.

The Skills API is for custom agent skills, which it lets you create and manage through `POST /v1/skills` and `GET /v1/skills`.

So a report that several requests need belongs with the Files API, and a custom skill for an agent belongs with the Skills API.